Section 230 is one of two entries under platform and intermediary liability in the Product Legal Currency Watch, a file in the claude-for-legal product-legal plugin that tracks law likely to have changed since model training. As last verified on 2026-05-10, the entry says that the US Supreme Court has taken cases on Section 230, so the latest status should be checked. It also warns that any reliance on §230 for AI-generated content is contested.